To have a script generate OpenTelemetry collector headers, Claude Desktop on 3P (third-party deployments, 1.30096.1 onward) needs the script's full path. Called without arguments, the script prints JSON like this, outranking both `otlpAuthMode` and `otlpHeaders`:

```json
{"Authorization": "Bearer …"}
```

Where the path comes from matters. Through the Enterprise Admin Console, an MDM profile or the local configuration file, it takes effect without consent. From a bootstrap server it waits for user approval, except when machine-scoped device management set the server's address, and `trustBootstrapDelivery` can override this. The path goes in `otlpHeadersHelper`, named "OTLP headers helper script" in the app.